Priya, an operations analyst, built her weekly reports and chats in Claude Desktop while her company used one inference provider. After the move to the Enterprise Admin Console, which gives her a different provider, she assumes the old work still runs through the old one.

It doesn't. Work that automatic import copies into the organization goes to whichever inference provider the console assigns her, regardless of where it was done originally. Scheduled tasks that arrive turned on run on the console's provider at their next scheduled time. Memory and instructions are sent to it in new conversations. Chats, tasks, and Code sessions reach it when she continues them. Chats and tasks also go to that provider whenever Claude reads them from another conversation.